**What survives uninstalling or disconnecting Claude Tag**

After a Slack workspace is disconnected from Claude Tag, or the app is uninstalled from it, Anthropic deletes workspace data such as sessions, memory, and routines, yet one kind of object is kept. It's owned by the Claude organization, so a single workspace leaving doesn't delete it. These organization-level objects are bundles, which carry credentials. The loss is limited to the spots inside that workspace where each bundle had applied.